Each time a runner logs a workout, a fitness coaching app edits the training summary in the first message of the chat and resends the whole history to the Claude API, including Claude's earlier thinking blocks. The next request fails with:

```text
The block is bound to a different conversation
```

This error occurs on a model with preserved thinking. It means that a thinking block was sent back after a change to the system prompt, the tools, or a message that comes before the block. The edited summary is such a message. To continue the current conversation, drop the invalid thinking blocks. To prevent the error, append updates instead of editing what was already sent: the coaching app leaves the original summary untouched and adds each new workout at the end of the conversation.